When the hosted anthropics/commerce-agents merchant agent on Managed Agents needs to show a staged change to an operator, it calls `present_change_preview`, and the business's own portal runs that call. The portal does the same for three more custom tools: `present_suggestions`, `present_digest` and `present_metrics`. The repository's name for this group of four portal-executed tools is presentation tools.